The Ideals plugin for Claude, according to its listing in the Claude marketplace, lets users run their Ideals data room from Claude. The listing names building project structures, managing users, searching and summarising documents and tracking project activity, and adds "and more." It says all of this happens through natural conversation and without switching tools, and it makes the claim of "no compromises on security."